**The MCP Inspector's shared core**

The shared core of the MCP Inspector, the testing and debugging tool for Model Context Protocol (MCP) servers, underlies all three of its clients: Web, CLI and TUI. Because of it, a connection behaves identically whichever client makes it. The three use the same transports, the same configuration files and the same OAuth state on disk. They also perform the same protocol-era negotiation, which concerns legacy operation versus modern (2026-07-28) operation.